**I run lots of subagents and background tasks in Claude Code. Could one of them shut down my whole conversation with that end-session tool?**

No. The tool you mean is EndConversation, which ends the current Claude Code session. Subagents, the helpers that handle a task in their own context window, never get it. Background tasks that share the main conversation's tool list do see EndConversation in that list, but calling it from there ends nothing.